**Where a Claude Code Workflows setting change appears in the Compliance API**

A change to a user's Claude Code Workflows setting for cloud sessions shows up in the activity feed of Anthropic's Compliance API, read with `GET /v1/compliance/activities`. The place to look is an activity of type `claude_user_settings_updated`, which covers personal settings and counts `claude_code_workflows_enabled` among the settings it records. Inside that activity's `updates` array, the change is represented by the `ClaudeCodeWorkflowsEnabled` object.